A population health coordinator worries about the people nobody notices: patients who are eligible for a therapy that could save their lives but are never flagged. She asks whether any company has applied AI to finding them. Anthropic's case study summary says Qualified Health uses Claude to identify patients who qualify for life-saving treatments but would otherwise go undetected. Justin Norden, MD and co-founder of Qualified Health, comments on the company's priorities on Anthropic's Claude healthcare solutions page: "Safety is non-negotiable in healthcare. Anthropic has been a clear leader in building models with strong safety foundations." The coordinator can follow the case study link on that page to read the complete Qualified Health story.